After moving an online shop's refund agent to the tool runner in Python SDK 2.16.0, a developer removed all of his approval code. Now some refunds never go out, and the session sits idle with a `stop_reason.type` of `requires_action`.

In Claude Managed Agents (beta), tool runners and environment workers from Python SDK 2.16.0, TypeScript SDK 1.16.0 and Go SDK 2.17.0 onward act on each custom tool call's permission outcome. They do not answer approval requests. When `evaluated_permission` is `ask`, the application remains responsible for the `user.tool_confirmation` event. This Python example declines a waiting refund:

```python
client.beta.sessions.events.send(
    "sesn_011CZkZAtmR3yMPDzynEDxu7",
    events=[
        {
            "type": "user.tool_confirmation",
            "tool_use_id": "sevt_011CZkZcNqT9bT4Xuw6Zr3Mo",
            "result": "deny",
            "deny_message": "This order was already refunded.",
        },
    ],
)
```

Setting `result` to `"allow"` approves it instead. The session continues after every blocking call is resolved.